An event-planning startup already runs an agent on Claude Managed Agents, Anthropic's fully managed harness for running Claude autonomously. Next quarter's roadmap has the agent remembering things and several agents working together. The developer expects to collect a separate opt-in string for each addition and has started a lookup table for them.

For three of these features the table is unnecessary. Memory for Claude Managed Agents became available in beta on April 23, 2026. Multiagent orchestration and Outcomes both entered beta on May 6, 2026. All three launched under the standard Managed Agents beta header, whose value is:

```
managed-agents-2026-04-01
```

This is the header that all endpoints required when Claude Managed Agents launched in beta on April 8, 2026, so the startup's requests can keep sending the value they already carry.